An application running Claude Opus 5.6, Opus 5.5, Opus 5, Sonnet 5.6, Sonnet 5.5, Fable 5.2, Fable 5.1, Fable 5, Mythos 5.2 or Mythos 5.1 can get a discounted retry on another model after a refusal when it calls the Messages API through the Claude API, Microsoft Foundry (hosted on Anthropic), or Claude Models on Google Cloud in either its Anthropic managed or Google managed form. The capability is fallback credit, which has beta status for all ten models on each of these four platforms.